**Q: What's actually bundled in the AppTweak API plugin for Claude? Just a connector?**

More than a connector: the AppTweak API plugin in the Claude marketplace includes two components. The first is the AppTweak API MCP, the piece that connects to `app.apptweak.com`. The second is named `apptweak-api-guidance`, and its job is to explain AppTweak's two AI plugins and when each one is the right choice. Both components ship in the plugin that AppTweak made for exploring the AppTweak API documentation and executing API requests from a coding agent.